Dmitri leads a two-person startup and gave Claude Code a large refactoring job. Part of the work went to subagents, the helper agents that take on pieces of a task. He wondered whether their file changes would be missing from his review afterward, or kept somewhere separate.

With the Replay Theater mod for Claude Code, they are in the same place as the rest: edits made by subagents are included in the main turn's replay. The mod groups work by turn using the `turn.start` and `turn.complete` events and skips subagent turns in that grouping, while it records the edits themselves from `tool.call`.

Once the main turn ends, Dmitri can type `/replay` and use Prev and Next, or the `p` and `n` keys, to move through the steps, including those that came from subagents.